**Memo to the key management team: attaching our key to a live Claude workspace**

*Request.* The application team has asked to attach a customer-managed key (CMEK) to a Claude Platform workspace that already serves traffic. Claude Platform here means the Claude API, set up in the Claude Console. The workspace is eligible for Enterprise Frontier Safeguards (EFS, in beta) but remains on Anthropic-managed storage.

*Today.* No key of ours is attached, so Anthropic encrypts the data with an Anthropic-managed key. A CMEK would instead be an encryption key held in our own key management service.

*Before approving.* Attachment is permanent, and it turns off some features. The application team should confirm what gets turned off before we proceed.

*Timing.* On a workspace with existing traffic, the key needs up to a day to take effect, so verification should not be booked for the same hour. If the team also changes Anthropic Human Review, that change applies in up to 2 hours, and Access Transparency, if turned on, starts recording within 2 hours. The key is the slowest of the three.

*What the result is called.* A CMEK on this workspace is part of Enterprise Data Controls, the feature set for EFS-eligible workspaces that stay on Anthropic-managed storage. On Claude Platform, the set also lets us turn off Anthropic Human Review. It isn't EFS and it isn't Zero Data Retention, because Anthropic continues to store our Sealed Safety Data.

*A question raised in the request thread.* Someone asked whether moving to our own bucket later would let us read that data. It would not. Sealed Safety Data is prompts, responses, and model reasoning encrypted in Anthropic's format, and it stays unreadable to us even in a bucket we own.